A junior backend developer has been asked to move finished meeting recordings into the company's bucket and doesn't know which parts of Zoom to learn first. The partner-built Zoom plugin in anthropics/knowledge-work-plugins narrows it down in its Recording Download Pipeline use case, which lists two skills.

The first, `webhooks`, covers receiving recording events, so the developer's server hears when a recording is done. The second, `zoom-rest-api`, covers downloading the recordings themselves. The architecture has three stages in a line. Zoom's cloud recording comes first, a webhook handler that the developer writes sits in the middle, and the company's own storage, such as S3 or GCS, is the destination. The handler is where both skills meet: it receives the event and then pulls the files down to pass them on to storage.